A business owner closing the month with Claude does not need one particular accounting system. If Xero is connected, Xero runs the close, and the same holds for MYOB, NetSuite, QuickBooks or Zoho Books, with an identical sequence of steps and an identical close packet at the end. This peer treatment of ledgers is a rule of month-end-prep, a skill in Anthropic's Small Business plugin, published in the anthropics/knowledge-work-plugins repository on GitHub.